**Porting hosted Managed Agents code to our own server: how much has to change?**

*We have working scripts against Anthropic's hosted Managed Agents service. I'm estimating the move to a self-hosted server and budgeted time for a new client library. Reasonable?*

You can drop the new client library from the estimate. A self-hosted Claude Managed Agents server has the same API as the hosted Managed Agents service, and you call it with the official SDK, cURL, or the `ant` CLI.

Two connection settings differ. The base URL becomes your server's address, and the API key becomes your server API key, which takes the place of a Claude API key. If someone else operates the server, ask that person for its address and how to authenticate. Leave some time for features, such as web tools or MCP servers, that need a setting on your server first.